**Where `2026-10-21` and `managed-agents-2026-04-01` go**

The values `2026-10-21` and `managed-agents-2026-04-01` appear as header values in the documented request that lists Claude memory stores on Amazon Bedrock. `2026-10-21` is sent in `anthropic-version`, a string header, while `managed-agents-2026-04-01` is sent in `anthropic-beta`, whose type is an array of AnthropicBeta. Both headers are marked optional on the beta endpoint that receives them, List Memory Stores (Amazon Bedrock), whose route is `GET /anthropic/v1/memory_stores`.